A fallback model needs spare rate-limit room in order to answer. In server-side fallback, a beta feature of the Claude Messages API, the fallback model is the one that the API tries after the requested model refuses, and its attempt counts against its own limits. If it has no room left, the app gets the refusal and no answer. The remedy is to size the fallback model's limits for the number of refusals that the app expects.